A release manager at a design agency keeps a spreadsheet of where each of the team's Claude plugins stands, and he fills it in by asking colleagues. The entries are vague and often out of date.

The Claude directory developer portal at claude.ai/directory/manage already records this for every plugin bundle submitted to the directory. He opens **Submissions** and selects the plugin. Its status appears next to the plugin's name, and the card underneath says what happens next.

A plugin bundle shows one of nine statuses: **Draft**, **Scanning**, **Needs changes**, **In review**, **Approved**, **Published**, **Not live yet**, **Delisted** or **Withdrawn**. If he keeps the spreadsheet, those nine values can serve as its status column, copied from the portal along with whatever next step the card names.